**Code review: a date and time tool for Claude on Amazon Bedrock**

The change under review is a Python tool function, meaning a function that is executed when Claude asks for it.

```python
from datetime import datetime, timedelta

def get_current_datetime(date_format="%Y-%m-%d %H:%M:%S"):
    return datetime.now().strftime(date_format)
```

**What works.** The function name is descriptive, `date_format` is a well-named parameter with a sensible default, and the function returns the current timestamp as promised. Descriptive argument names are a best practice for any tool function written for Claude.

**Gap: no input validation.** The `date_format` value goes directly into `strftime`, and a meaningless format slips through without complaint:

```python
get_current_datetime("lkajsflkajsfd")
# returns "lkajsflkajsfd"
```

No exception is raised, and the output contains no date. Tool functions should validate their inputs and raise an error when validation fails.

**A pattern to borrow.** A `get_weather` tool function shows the idea: it raises a `ValueError` when `location` is empty, and otherwise returns a weather API response as JSON. In outline:

```python
def get_weather(location):
    if not location:
        raise ValueError("location cannot be empty")
    # otherwise call the weather API and return its response as JSON
```

**Why the error text matters.** When Claude gets an error from a tool function, it will try to call that function a second time. Errors should therefore be meaningful. A message that names the bad argument and says what was wrong gives Claude something to correct on its next call.

**Requested change.** Check `date_format` before using it, and raise an error that explains what a valid format looks like.